An LLM answering business questions needs to know what a data domain means, what one row represents and which filter every query applies before it writes SQL. Anthropic's data team puts those three items (Business Context, Entity Grain and Standard Hygiene Filter) under a Quick Reference heading at the top of each per-domain doc. Five more sections follow: Dimensions, Key Tables, Gotchas, Best Practices / Common Query Patterns, and Cross-References. This skeleton, titled "[Domain] Tables", appears in the June 3, 2026 article "How Anthropic enables self-service data analytics with Claude."